A coordinator screening patients for a clinical trial asks for smoking history from a batch of clinic notes. Some notes say nothing about smoking at all, and he needs those kept apart from notes that gave an answer. In the clinical-note-extract skill from Anthropic's anthropics/healthcare GitHub repository, Claude scans each note for candidate spans, meaning passages of text that answer a variable in the schema. When there are zero candidates, the entry is emitted in this shape, with the variable's name in place of the dots:

```json
{"name": "...", "value": null, "null_reason": "not_mentioned"}
```

The skill treats absent values as explicit nulls with a reason, never guesses. The coordinator can therefore read `not_mentioned` as a statement that the note contained no text answering that variable.